**Q: Our security lead wants outside access to an internal MCP server cut off right now. Does archiving the MCP tunnel in the Claude Console take effect quickly, and can we undo it afterward?**

It takes effect immediately, and you can't undo it. An MCP tunnel on Claude Platform (in research preview) routes traffic to MCP servers running in your private network. As soon as you archive it, the tunnel stops accepting connections, and the action is permanent.

Rotating the tunnel token behaves differently. **Rotate token** invalidates the current token and issues a new one, but it doesn't sever cloudflared connections that are already established. Choose **Archive** only when you're sure that you won't need this tunnel again.